CMEK on Claude Platform applies a condition to workspaces: a workspace with a key attached must retain data. The key in question is a customer-managed encryption key (CMEK), created in the organization's own AWS KMS, Google Cloud KMS, or Azure Key Vault and used by Anthropic to encrypt certain data at rest. The retention condition is one of the commitments an organization accepts, alongside the fact that an attached key can't be removed or replaced.